# Questions and answers: broken files behind Claude Code plugin errors

**`claude plugin install` exited with code 1 and mentions a manifest. Which plugin is at fault?**

Read the prefix `Failed to install plugin "<name>@<marketplace>":`, which has the real name. In the shell, the name shown in the manifest error line may be only a temporary directory name.

**How do "corrupt" and "invalid" differ?**

Both mean the plugin was fetched but its manifest, `.claude-plugin/plugin.json`, couldn't be read. A `corrupt manifest file` comes with `JSON parse error:` and isn't valid JSON. An `invalid manifest file` comes with `Validation errors:`; it parses but breaks the schema, as with `name: Invalid input` when a required field is missing.

**Can I install the plugin anyway?**

No. Installation is blocked until the author fixes the file. If you wrote the plugin, `claude plugin validate <plugin-directory>` in your shell shows the same error with the offending path. If not, report it to the owner of the marketplace, the catalog the plugin comes from.

**What about `The list of installed plugins (installed_plugins.json) could not be read`?**

That message appears when Claude Code can't replace your marketplace with one that managed settings declare. Run `claude plugin list` in the shell, and if it reports a record this version of Claude Code can't read, follow the fix for that report. If it doesn't, repair the JSON in `~/.claude/plugins/installed_plugins.json` or restore the file from your own backup. Then start a new interactive session so the replacement can happen.

**And `Marketplace directory not found at path: <path>`?**

The marketplace's own directory is gone. When the marketplace was added from a local path, that folder moved or was deleted. Restore it, or remove the marketplace and add it from the new location.